**Q:** Advisor tool in Go: is declaring it in `Tools` enough, or do I need to switch something on?

**A:** You also need the beta client path and a beta flag. The advisor tool is a beta, server-side Claude API tool, and the Go SDK exposes it through `client.Beta.Messages.New` with `anthropic.BetaMessageNewParams`. Add this field to those params:

```go
Betas: []anthropic.AnthropicBeta{anthropic.AnthropicBetaAdvisorTool2026_03_01},
```

The tool declaration sits in the same struct, in a `[]anthropic.BetaToolUnionParam` slice using the `OfAdvisorTool20260301` variant. Note the two spellings of the date: the flag constant ends in `2026_03_01`, while the tool type is `anthropic.BetaAdvisorTool20260301Param`. The advisor model named on the tool must be greater than or equal to the top-level executor model, and invalid pairs return 400.